To point a group of Claude subagents at a particular repository, go to that repository's root, or whichever folder holds the work, and start the script there. This is how the working location is chosen in the Claude API's Python example of orchestration mode, a session-wide setting that makes parallel fan-out the default. The quoted argument in the command below is the task for the agent.

```bash
python orchestration_mode.py "Review this repository for flaky tests and propose fixes."
```